**Displaying the whole chat when only new messages are sent**

Since the SDK helper for Claude API message threads (beta) uploads just the new messages on a continue turn, a chat screen needs the complete history from somewhere else. The helper has it: `thread.messages`, or `thread.Messages` in C#, `thread.Messages()` in Go, `thread.messages()` in Java and `$thread->messages()` in PHP. It also reports the response `id` that the coming turn builds on. That value is `thread.previous_message_id`, named `thread.previousMessageId` in TypeScript, `thread.PreviousMessageID` in C#, `thread.PreviousMessageID()` in Go, `thread.previousMessageId()` in Java and `$thread->previousMessageId()` in PHP.

```python
history = thread.messages
last_id = thread.previous_message_id
```